Sticky notes cover the wall at a camper van insurance brokerage: say hello, explain coverage, share links, ignore weather chat, get a price. The developer needs to sort them into a structure before building a chatbot on Claude Platform.

The car insurance example in Anthropic's customer support guide divides Claude's work into four task groups:

1. Greeting and general guidance: greet warmly and give general information about the company and the interaction.
2. Product information: explain coverage, answer follow-up questions about the quote or insurance details, and offer links to sources when appropriate.
3. Conversation management: stay on topic and redirect off-topic questions.
4. Quote generation: ask eligibility questions, adapt to the responses, submit the details to the quote generation API, and present the quote.

Each sticky note moves under one heading, giving the developer a list for prompting and evaluating Claude.